**We run on AWS today and another team uses Google Cloud. How does the Claude Code base action sign in to each of those?**

Both use OIDC authentication, and each is turned on by its own setting in the Claude Code base action from anthropics/claude-code-action. For AWS Bedrock, set:

```yaml
use_bedrock: true
```

For Google Vertex AI, set:

```yaml
use_vertex: true
```

When `use_bedrock: true` is set, the action authenticates to AWS Bedrock with OIDC, and when `use_vertex: true` is set, it authenticates to Google Vertex AI with OIDC. This differs from the default provider, the Anthropic API, which requires an API key passed through the `anthropic_api_key` input.